Marta builds an internal reporting tool for a logistics company. During prototyping she created several Skills through the Claude API, and one of them, an early invoice formatter, has been replaced. She wants it gone and wonders whether she has to send an update that blanks it out.

The Claude API has a dedicated Delete Skill endpoint for this job. Marta sends an HTTP request with the `DELETE` method to the path `/v1/skills/{skill_id}`, putting the old formatter's identifier in place of `{skill_id}`:

```bash
curl https://api.anthropic.com/v1/skills/$SKILL_ID \
    -X DELETE \
    -H 'anthropic-version: 2026-10-21' \
    -H "Authorization: Bearer $ANTHROPIC_API_KEY"
```

When the call succeeds, the Claude API answers with an object whose `type` is `"skill_deleted"` and whose `skill_id` names the Skill that was removed.